# Anatomy of `BetaSystemMessageParam`

Among the per-role message types in the Claude SDKs for API version `2026-10-21`, the beta system message differs most from its siblings. It is one of three members of the `BetaMessageParam` union, beside `BetaUserMessageParam` and `BetaAssistantMessageParam`, and it is unusual in three ways.

## Its blocks have a dedicated type

General content blocks don't fit here.

- **C# v13:** `BetaSystemMessageParamContent` holds either a string or a list of `SystemMessageContentBlock`. A `List<BetaContentBlockParam>` has stopped converting to it.
- **Java v3:** the block type is `BetaSystemMessageParam.Content.SystemMessageContentBlock`, whose factories are `ofText`, `ofToolAddition` and `ofToolRemoval`.
- **Go v2:** `Content` is a `[]BetaSystemMessageParamContentUnion`, covering `text`, `tool_addition` and `tool_removal` blocks. `NewBetaSystemMessage` expects blocks of that type, so a text block is written differently:

```go
// v1
anthropic.NewBetaTextBlock("Be brief.")

// v2
anthropic.BetaSystemMessageParamContentUnion{OfText: &anthropic.BetaTextBlockParam{Text: "Be brief."}}
```

## It owns two fields

`ClearAt` and `OutputConfig` are found on `BetaSystemMessageParam` in C# v13 and Go v2, and no longer on `BetaMessageParam`. Go's naming follows the move: the `BetaMessageParamClearAt` type and its constants now begin with `BetaSystemMessageParamClearAt`.

## Its content is optional

A beta system message may carry no content at all, and this shows up on the whole union. In TypeScript (`@anthropic-ai/sdk` v1), `content` on a `BetaMessageParam` may be `undefined`. In C# v13, `BetaMessageParam.Content` may be `null`. Java v3's beta `content()` returns `Optional<BetaMessageContentParam>`, whereas the non-beta method returns a `MessageContentParam` directly.